Who keeps strangers away from the job-queue server? A print shop's developer is connecting that server to Claude and wants to know whether her own firewall rules are still needed.

They are. With a Claude Enterprise MCP tunnel, a path from Anthropic to a proxy in the shop's network that forwards requests to MCP servers (servers offering tools to Claude), Anthropic takes on two access duties. It restricts tunnel access so that only Anthropic can send requests, and it sends Claude's requests only to tunnels that the organization owns. Network access to the proxy and to the MCP servers is the organization's to restrict. That work matters because the proxy doesn't authenticate its caller: any process that can reach it can reach the MCP servers. She should limit which machines in the shop can connect to either one.